**Q: Host requirements for running a Claude Enterprise MCP tunnel under Docker Compose?**

Four things are needed for the deployment:

* A Linux machine, either a host or a VM, with Docker Compose 2.24 or later
* A user account that can use Docker and `sudo`
* cosign 3 or later, the tool that checks the signatures on the tunnel release
* OpenSSL 3

Check the version numbers in particular, since having the tools installed isn't sufficient: Compose below 2.24 or cosign below 3 falls short. This list covers only the deployment itself. The organization has separate prerequisites, such as the Enterprise plan and access to MCP tunnels, and the network needs its own firewall rules.